**Worked example: registering an on-premise kubeadm cluster with Claude WIF**

A team runs a kubeadm cluster in its own data center and wants its pods to call the Claude API through Workload Identity Federation (WIF), where a cluster-signed token is exchanged for an Anthropic access token.

An engineer who has permission to create service accounts, federation issuers and federation rules in the Anthropic organization opens the Workload identity page of the Claude Console at `platform.claude.com/keys/workload-identity`. She clicks **Connect workload** and picks the **Kubernetes** tile. The wizard covers three steps: registering the issuer, creating a service account and creating a federation rule. The Admin API accepts the same values for teams that prefer it.

First she needs the issuer URL, so she asks the cluster:

```bash
kubectl get --raw /.well-known/openid-configuration | jq -r .issuer
```

It prints `https://kubernetes.default.svc.cluster.local`, the typical kubeadm value. WIF needs the API server's `--service-account-issuer` flag configured, and most distributions do that by default.

That address is not publicly reachable, so she chooses the **inline** JWKS source and retrieves the cluster's key set from inside the cluster:

```bash
kubectl get --raw /openid/v1/jwks
```

The response is wrapped as `{"keys": [...]}`. She copies only what is inside the `keys` array, leaving the wrapper out, and the issuer ends up like this:

```json
{
  "name": "onprem-k8s",
  "issuer_url": "https://kubernetes.default.svc.cluster.local",
  "jwks": {
    "type": "inline",
    "keys": [{ "kty": "RSA", "kid": "...", "n": "...", "e": "AQAB" }]
  }
}
```

The internal hostname causes no trouble, because with `inline` keys Anthropic only checks that `issuer_url` matches the JWT's `iss` claim and never connects to it. Had the issuer been public, she would have set `"jwks": {"type": "discovery"}`.